Before scripting edits to the instructions, repositories, plugins, credentials, or domain entries of a Claude Tag Bundle, check two separate things. First, what kind of Bundle is it? If it's the on-call Bundle, has an unsupported attachment, or is managed by Claude Tag, some or all edits are possible only in claude.ai. Second, does the organization have restricted changes? These two answers decide whether the Claude Tag API, which is in beta and open only to Claude Enterprise organizations, can modify what it calls the Bundle's contents.